`BetaModelInfo` is the object returned by the Claude API's beta Get a Model endpoint, `GET /v1/models/{model_id}`. In the endpoint's example 200 response, it carries twelve top-level fields: `id`, `allowed_fallback_models`, `capabilities`, `created_at`, `deprecated_at`, `display_name`, `lifecycle`, `line`, `max_input_tokens`, `max_tokens`, `retires_at` and `type`. The `type` field holds this value:

```json
"type": "model"
```